**Skilljar dates in Claude Academy enrollments**

Skilljar was the course site before Claude Academy, and some enrollments that the Admin API lists came from it. For those, `created_at` holds the date from Skilljar. This fits the field's meaning on every enrollment returned by `GET /v1/organizations/academy/enrollments`: `created_at` is the time, in UTC, when the member first enrolled in the course.